**I'm fairly new to this, so tell me if I've got the idea right. With the Swift package that brings Claude to Apple's Foundation Models framework, my app could do the small stuff on the phone and only pass the harder requests to Claude?**

That is the right picture. According to Anthropic's changelog entry of June 9, 2026, the beta Swift package lets an app keep quick, local tasks on the device and hand off to Claude when a request needs more. The entry names four such needs: multi-step reasoning, code generation, web search, and code execution. The split is possible because the package adds Claude as a server-side `LanguageModel`, called through the same `LanguageModelSession` API as Apple's on-device model.